"What do I need to have ready before I begin?" Priya tutors secondary-school students in chemistry, and she wants a site for her lessons but is unsure what to prepare.

For Website Generator by B12, a plugin in the Claude marketplace on claude.com that builds websites and web apps, the listing asks for two things at the start. The first is a name for the project or business. The second is a description of what to build, and the listing offers goals and structure as examples of what that description can cover.

Priya might supply the name "Priya's Chemistry Tutoring." Her description could state the goal, attracting new students, and the structure: a home page, a page on the topics she teaches, and a page about her background. With the name and the description written, she has what the plugin asks for to start.